**`budget`: what it blocks and what it lets through**

`budget` stops new tool calls from running once a Claude Managed Agents session reaches it. With async tools it lets other things through: open scripts and their open calls can continue, and a call you allow still runs. The list cost can therefore pass the cap. The amount is in cents, so "500" is $5. Set it when creating the session, because a budget can't be added later.